Before approving a rewrite of her company's automated support line, Amara, an operations analyst at a furniture retailer, has two questions. What are callers actually asking about, and what will the change cost to run?

The ElevenLabs plugin for Claude helps with both when the line is built on ElevenAgents, the ElevenLabs product for voice and chat agents. According to its Claude marketplace listing, users can review conversations, read transcripts and explore the topics their agents handle, which answers her first question. For the second, the plugin lets users estimate LLM (large language model) usage and cost before making changes. Its tool list includes `agents_calculate_llm_usage`.

Amara signs in with ElevenLabs to connect the workspace to Claude. She can then read the transcripts, look at the topics and get the estimate in the chat before anything is altered.